**One exception family for failed Claude calls in Python**

Wedding seating suggestions are a small extra in an event-planning app. If Claude can't be reached or turns a request down, the page should show "Try again later" and carry on. The developer has been adding `except` lines one by one as new failures show up.

The Anthropic Python SDK groups these failures under one base class. It raises a subclass of `anthropic.APIError` in two situations: when it can't connect to the API, and when the API returns an error response with a 4xx or 5xx status. Catching the base class covers both:

```python
import anthropic

client = anthropic.Anthropic()

try:
    message = client.messages.create(
        max_tokens=1024,
        messages=[{"role": "user", "content": "Seat 40 guests at 5 tables."}],
        model="claude-opus-5-6",
    )
except anthropic.APIError:
    print("Try again later")
```

When more detail is needed later, two subclasses carry it: `APIConnectionError` for connection failures and `APIStatusError` for error responses.